**Response blocks in Go all have the same type. How do I tell them apart?**

*Every element of `resp.Content` shows up as `ContentBlockUnion`. I expected separate text and tool call types, and I want the tool arguments in my own struct.*

`ContentBlockUnion` in the Anthropic Go SDK is a flattened struct. Call `block.AsAny()` to get the actual variant and type-switch on it. For a tool call, `variant.JSON.Input.Raw()` returns the input as a raw JSON string that you can hand to `json.Unmarshal`:

```go
for _, block := range resp.Content {
    switch variant := block.AsAny().(type) {
    case anthropic.TextBlock:
        fmt.Println(variant.Text)
    case anthropic.ToolUseBlock:
        var in struct {
            City string `json:"city"`
        }
        if err := json.Unmarshal([]byte(variant.JSON.Input.Raw()), &in); err != nil {
            log.Fatal(err)
        }
    }
}
```

Convert the string to `[]byte` first, as shown, because `json.Unmarshal` takes bytes.